Two mistakes follow from treating every Claude call through Google Cloud as a Vertex AI call: constructing `AnthropicVertex`, and ruling out features because Vertex AI limits them. Neither fits the offering that Anthropic operates at `claude.googleapis.com`. For that offering, start from Claude API behavior and adjust only for documented platform or feature-availability differences. Its beta SDK clients have `GoogleCloud` in their names (`googlecloud` in Go), and its full name is Claude Models on Google Cloud (Anthropic managed).